Can one workspace hold Claude traffic from many customers at once? It can, and so every request sent there has to say whose it is by carrying the ID of a user profile, the API record for a customer or application. The workspace is also the unit of coverage: after it has the safeguard turned on, no request in it is left out. This workspace-level design is how Enterprise Frontier Safeguards (EFS) works for your customers, an offering that is in beta.